The `cold-start-interview` skill in Anthropic's product-legal plugin (claude-for-legal repository) opens Part 2, on the review process, with a request for existing material. Claude is told to ask whether the user has a launch review framework, a risk calibration table or prior launch review memos to paste or share by file path. When something is uploaded, Claude is to read it, extract the framework, confirm what it found and skip the corresponding detailed questions. The extraction covers the categories, the P0/FYI cuts (blockers versus informational items) and the house format. A "no" leads to questions asked one at a time.